`appid` is the claim that holds the calling identity's client ID in a Microsoft Entra v1.0 token. It takes the place of `azp`, and no token ever contains both claims. This affects Workload Identity Federation for the Claude API, where a federation rule lists the claims a token must match before Anthropic exchanges it for an access token. A rule that matches on `azp` never passes against a v1.0 token, so a client ID match for that version has to use `appid`.